Access to MCP tunnels is something that a Claude Enterprise organization requests from its Anthropic account team, even after taking part in the research preview, because research preview access doesn't carry over. To see where the organization stands, open the research preview tunnel's page in **Organization settings > Tunnels**. An organization with access sees a **Beta** badge or a **Beta token** there. If both are missing, ask the account team for access and then look at the page again.